**Five overstatements about Claude benchmark results, rewritten accurately**

Summaries of Anthropic's "Optimizing for cost and intelligence" page for the Claude Platform tend to lose their conditions. Each sentence below goes too far and is followed by a version that holds.

**"Medium effort is always as good as the default."** Effort is a per-request level that trades cost for intelligence. The finding is narrower: Claude Fable 5 at `medium` matched its default's accuracy on WideSearch, DeepWideSearch, BrowseComp and GDPval, at about 70% to 87% of the cost. The default showed no measurable advantage on any of those four.

**"Low effort halves the bill for free."** On the same four benchmarks, Claude Fable 5 at `low` cut cost per task by a third to a half. Half is the top of the range, and the saving came with 1 to 3 points lost.

**"Anthropic's GDPval scores match the published ones."** GDPval is OpenAI's 2025 benchmark, "GDPval: Evaluating AI Model Performance on Real-World Economically Valuable Tasks," which grades knowledge-work deliverables against rubrics. A Claude model graded Anthropic's run, so absolute scores may differ from published results.

**"The cost-concentration chart shows everything that was spent."** That WideSearch chart is costed from per-request billing records and holds 59 of 60 runs. One run, billed $10.91 USD out of $432.31 USD, is absent because no cost was recorded with its result.

**"Training exposure has been ruled out."** The page describes a check for recall, where a model reproduces parts of tasks from training, on SWE-bench Pro. That is Scale AI's benchmark from the 2025 paper "SWE-Bench Pro: Can AI Agents Solve Long-Horizon Software Engineering Tasks?" The page still advises confirming its comparisons on your own tasks.